**I assumed the Mapbox connector only gives Claude flat 2D maps. Is that correct?**

That assumption is mistaken, going by the connector's listing in the Claude marketplace, which names an immersive 3D map among the things you can build. You describe a place along with a mood, and the result is an interactive 3D scene. The example given is the Monza circuit at dusk, with a camera that orbits the track. Both sample prompts on the listing involve 3D terrain as well, one for a hike up Mount Fuji and one for a road trip around New Zealand's South Island.